At a multi-manager firm, where investing is divided among teams known as pods, each pod's skills and memory are kept apart from those of the other pods. A skill here is a written account of how a piece of work is done. This pod-by-pod separation is described in Anthropic's guide "The AI investment firm," under the control named "Access follows existing permissions."